# Troubleshooting: a `foundry` upstream that doesn't serve requests

This checklist applies to a Claude apps gateway whose `gateway.yaml` sends model requests to Microsoft Foundry with `provider: foundry`. Work through the checks in order.

**Is each model mapped to a deployment?** Microsoft Foundry works with deployment names chosen by an admin rather than with canonical model IDs. The gateway needs a `models:` block that pairs every canonical ID you offer with your own deployment name. Compare the names in the block with the deployments that exist.

**Does the gateway's identity have a role on the resource?** It needs either `Foundry User` or `Cognitive Services User`, granted on the Microsoft Foundry resource.

**Which identity is in use?** With `auth: { use_azure_ad: true }`, the gateway resolves credentials through `DefaultAzureCredential`. That can mean Managed Identity on AKS, ACI or App Service, the Azure CLI, or environment credentials. Verify that the identity it resolves to is the one holding the role.

**Is the API key reference written correctly?** A gateway hosted outside AKS, ACI and App Service can use a key from an environment variable. Inside braces, the reference has to be quoted:

```yaml
    auth: { api_key: "${FOUNDRY_API_KEY}" }
```

The block form is written without quotes:

```yaml
    auth:
      api_key: ${FOUNDRY_API_KEY}
```

Boot fails if the variable is undefined. Keep in mind that such a key covers the whole project and isn't rotated automatically.

**Did the gateway restart?** It reads `gateway.yaml` once, at startup, so edits apply only after a restart.